**Moving Claude API code from a laptop into a build pipeline**

A script that calls the Claude API may start life on a developer's laptop and later run inside a CI job. The move changes the recommended credential, because Claude Platform matches authentication to the location of the running code. While the script lives on the developer's own machine, signing in with the `ant` CLI is the method to use. Once it runs in CI, or on a server with an identity provider, the right choice becomes Workload Identity Federation.